**Questions and Answers: What Blank Metal Has Built for Itself**

Blank Metal is a small AI-native engineering firm whose primary tool is Anthropic's Claude Cowork. The answers draw on what Chief Revenue Officer Elli Rader told Anthropic.

*How does the firm keep its output on brand?*
Brand voice and visual guidelines are embedded through skills, which Rader described as a way to package solutions and share them org-wide. Decks, docs and deliverables that come out of Cowork align automatically, and nobody applies the guidelines individually.

*What else are skills used for?*
The team built internal skills to eliminate friction points that would otherwise slow it down. Whatever can be packaged into a reusable skill gets shared across the organization.

*What does the team make for client presentations?*
It builds artifacts, dashboards and HTML-based visualizations.

*Did any build need reworking?*
Rader's scheduling automation did. It began as a Cowork task and started giving errors after a couple of weeks; she said Claude suggested making it a project, and she did so. Once a client picks a time and the team tells Claude, it finalizes the time, invites the client, adds a Zoom line and deletes all the other calendar holds.

*What is Lectern?*
Lectern is the real-time live training companion that Blank Metal built internally for its Claude Code and Cowork sessions. The presenter controls a shared session, while participants either follow live or navigate at their own pace. Most run it beside their terminal so that they can implement right away and not just watch a demo.